Claude Platform on AWS is operated by Anthropic and is treated like the first-party Claude API. The feature-availability limits of Amazon Bedrock, the service that AWS runs as a partner, do not apply to it. Managed Agents differs in three ways only. A session runs autonomously for at most 6 hours before needing reauthentication. Sessions on self-hosted environments cannot attach memory stores. Self-hosted workers authenticate with IAM/SigV4 or an AWS-Console API key plus the `AnthropicSelfHostedEnvironmentAccess` managed policy.